**Q: How do I write the model name for Claude Opus 5.5 on Bedrock? Just `claude-opus-5-5`?**

Put the provider in front. On `bedrock-mantle`, the endpoint where Amazon Bedrock serves Claude through the Messages API, model IDs begin with the prefix `anthropic.`, so Claude Opus 5.5 is `anthropic.claude-opus-5-5`. Other models follow the same form: Claude Sonnet 5 is `anthropic.claude-sonnet-5`, and Claude Haiku 4.5 is `anthropic.claude-haiku-4-5`.

A request body for Claude Opus 5.5 has the shape used with the Claude API, with the prefixed ID in `model`:

```json
{
  "model": "anthropic.claude-opus-5-5",
  "max_tokens": 1024,
  "messages": [
    {"role": "user", "content": "Hello, Claude"}
  ]
}
```